**Stopping a loop in Claude Code**

A loop in Claude Code, which runs a prompt on an interval between turns, ends differently depending on its type. A self-paced loop stops when you press Escape while it is waiting for its next run. A loop on a fixed interval keeps running until you ask Claude to cancel it or until seven days pass.